**Known-good and known-bad harness test**

The known-good and known-bad test sends two inputs through an eval's whole pipeline before the first full pass on the Claude API. The known-good input is an oracle: the reference answers, or a variant that should score near 100%. The known-bad input is a null baseline: empty output, a constant answer, or the majority class. The two runs take minutes and catch most wiring bugs before those bugs cost a full pass.